**`McpServerToolPolicy` in the TypeScript Agent SDK**

`McpServerToolPolicy` describes a single entry in the `tools` list of an `McpSdkServerConfigWithInstance`, the configuration for an in-process MCP server. Each entry names one of that server's tools and sets the permission policy for calls to it. The list requires Agent SDK v0.3.301 or later and Claude Code v2.1.301 or later. It sits beside the config that `createSdkMcpServer()` returns:

```typescript
mcpServers: {
  records: {
    ...records,
    tools: [{ name: "delete_record", permission_policy: "always_ask" as const }]
  }
}
```

Here `records` is the value returned by `createSdkMcpServer()`.